After adding a system prompt midway through a long session, the maker of a tabletop-game narrator notices something odd. The size reported for the conversation went down, although text was only added. He starts writing code to tally the stored reasoning himself and correct what looks like a bug.

Claude API token counting can produce exactly this result. His requests set `thinking.block_binding.prefix_mismatch_behavior` to `"drop_block"` under the beta header `anthropic-beta: thinking-binding-controls-2026-08-01`. The new system prompt changed what comes before the earlier thinking blocks, so they fail the prefix check, the test that preceding content is unchanged since Claude produced a block. Those blocks get dropped, and token counting excludes dropped blocks from its total. The lower figure reflects their removal. The counting response won't name the excluded blocks, because it has no `input_transformations` array.